After an hour of searching the Claude Console, a data engineer at a hotel chain still can't find her company listed there, nor any admin key to copy. She needs usage and cost figures for a budget review, and the chain uses Claude Enterprise on claude.ai through a parent organization.

Nothing is misconfigured. Claude Enterprise parent organizations do not appear in the Claude Console, and they carry no Admin API keys. The legacy Usage and Cost API (`/v1/organizations/usage_report/messages` and `/v1/organizations/cost_report`) isn't available to Claude Enterprise organizations either, so tutorials built on those endpoints don't apply.

Her route is an Analytics API key, used with the Usage and Cost Analytics API, which is in beta. For a Claude Enterprise parent organization such as hers, the Analytics API key is the only path to this usage and cost data.